An agency producer named Lucía is scoping three client projects that each need live meetings inside them: a phone app for both major mobile systems, a desktop tool, and an interactive showroom built in a game engine.

The Zoom plugin's Meeting SDK skill (`build-zoom-meeting-sdk-app`) describes a Zoom Meeting SDK wrapper, a layer that exposes the SDK to another framework, for each case. The React Native SDK is an iOS/Android wrapper, and `react-native/SKILL.md` covers join/start flows and bridge setup. The Electron SDK is a desktop wrapper, with auth/join flows, module controllers and raw data described in `electron/SKILL.md`. The Unreal Engine option is a C++/Blueprint wrapper, covered in `unreal/SKILL.md`.

The showroom team has one more file to read while planning: `unreal/references/unreal-reference-map.md`, the Unreal wrapper's reference map, which includes version-lag notes.